A team upgrading its e-commerce back office to Claude Opus 4.8 has jobs of very different weight, from tagging products to analyzing supplier contracts. They want to pay less and wait less on the easy jobs while keeping full capability for the hard ones.

The effort parameter is the control for this. It tunes Claude's intelligence against token spend, so capability can be traded for faster speed and lower cost. Claude Opus 4.8 has five levels: `max`, `xhigh`, `high`, `medium` and `low`.

Effort is likely to matter more on Claude Opus 4.8 than on any earlier Opus model, so an upgrade is the moment to experiment with it actively. The team can run each job type at several levels and compare quality with token usage, perhaps trying `low` for short tagging calls and using at least `high` for the contract analysis.